**`availableModels` and subagent fallback**

`availableModels` is an allowlist of models in Claude Code settings. When it blocks the model set for a subagent other than `web-fetch`, the subagent runs on the first of these that applies:

1. If the blocked value is a family alias, the newest permitted version in that family, on providers that support this substitution.
2. The model in the `CLAUDE_CODE_SUBAGENT_MODEL` environment variable, if you set it, under these same rules.
3. The main conversation's model, or the spawning subagent's model for a nested subagent.